**What happens if `extract_fields.py` from the PDF Skill example gets called without an output path?**

It prints a usage line and stops with exit code 1. The Python script, bundled in Anthropic's example Agent Skill as `pdf/extract_fields.py`, checks `len(sys.argv) != 3` before doing any work:

```python
from pypdf import PdfReader

def write_field_info(pdf_path: str, output_path: str):
    """Extract form fields from PDF and store as JSON."""
    reader = PdfReader(pdf_path)
    fields = get_fields(reader)
    with open(output_path, "w") as f:
        json.dump(fields, f)

# ... omitted ...

if __name__ == "__main__":
    if len(sys.argv) != 3:
        print(f"Usage: python {sys.argv[0]} <pdf_path> <output_json_path>")
        sys.exit(1)
    write_field_info(sys.argv[1], sys.argv[2])
```

Given both arguments, it calls `write_field_info`, which opens the PDF through pypdf's `PdfReader`, collects the form fields and saves them as JSON using `json.dump`. Part of the file is omitted in this excerpt, as the comment marks.